An MCP (Model Context Protocol) resource with an unusual MIME type is treated differently depending on which beta helper of the Anthropic TypeScript SDK receives it. Converting it for upload with `mcpResourceToFile()` works, since every MIME type is accepted there. Converting it to message content with `mcpResourceToContent()` fails if the Claude API doesn't support that type. The prompt converter `mcpMessages()` fails on unsupported values too, and resource links count among them for both functions. The error raised in these cases is `UnsupportedMCPValueError`.